**One of our tools creates support tickets. A teammate's PR enables `runToolsEagerly` on the Claude tool runner. Approve?**

Not for that tool. The option, `runToolsEagerly` in TypeScript and `run_tools_eagerly` in Python, should stay off for tools with side effects, and creating a ticket is one.

With it on, the beta tool runner can execute a complete tool call before the turn stops. That includes a turn that ends with `schema_enforcement_failed`, the stop reason that models later than Claude 5.5 can return in the rare case that output doesn't match your schema. The runner ordinarily skips such a turn's calls, but with eager execution the ticket may already exist by then.